**Questions and answers: mITT, binary endpoints and secondary endpoints**

These answers describe the statistical plan that the clinical-trial-protocol skill, from Anthropic's anthropics/healthcare repository, has Claude write into a preliminary clinical trial protocol.

**What happens to a participant who withdraws consent after randomization but before dosing?**
That person is excluded from the modified Intent-to-Treat (mITT) population, which consists of randomized participants who received at least one dose of study intervention.

**Can mITT be the main efficacy population?**
It can if the protocol specifies it, and it can also serve as a supportive efficacy analysis. Choosing it as primary needs a stated rationale. The skill's sample wording is "Participants never dosed have no opportunity to benefit".

**How is a success-or-failure primary endpoint analyzed?**
A binary endpoint is modeled with logistic regression:

```
logit(P[success]) = Intercept + Treatment + [Covariates]
```

Four results are reported: the odds ratio with a 95% confidence interval (CI), a p-value from a Wald or likelihood ratio test, the risk difference, and the relative risk.

**Is there another test for binary data?**
The skill names the chi-square test as an alternative, or Fisher's exact test if counts are below 5.

**Which population do secondary endpoints use?**
Each of the 2 to 5 secondary endpoints is analyzed in the Intent-to-Treat (ITT) population, which includes everyone randomized. Analysis of covariance, logistic regression or Cox regression gives a mean difference, odds ratio or hazard ratio, with a 95% CI and a p-value.

**How is the testing of several secondary endpoints handled?**
Three strategies are offered, and the protocol states one. It may test hierarchically in a specified order, apply a Bonferroni/Holm adjustment, or make no adjustment and treat the analyses as exploratory.